# Troubleshooting Claude Code errors in a ZDR organization

These entries apply to Claude Code on Claude for Enterprise with Zero Data Retention (ZDR) enabled, where Anthropic doesn't store prompts and responses after returning them, except to comply with law or combat misuse.

**A feature shown at startup returns a policy error.**
The terminal can display a feature that ZDR disables. Such features are blocked in the backend whatever the client shows, and using one returns an error indicating that the organization's policies do not allow the action.

**`/feedback`, `/bug` or `/share` is refused.**
This is expected. Submitting feedback sends conversation data to Anthropic, so all three commands are disabled under ZDR.

**Claude Fable 5.2, Fable 5.1 or Fable 5 is missing or disabled in `/model`.**
Where the organization can't use these models, the picker omits them or shows them as disabled. Editing client configuration won't help, because the server rejects requests for them.

**A data retention message appears.**

```text
In order to access this model, your organization or workspace must have data retention enabled.
```

Switch to Opus 5.5, which is available under ZDR:

```text
/model claude-opus-5-5
```

Should the message come back, change the model in the place where you set it.

**Claude Opus 5.6 is unavailable although it is the default on most plans.**
Opus 5.6 is a Covered Model and requires data retention. The exception is an organization that Anthropic confirms as eligible to use it under ZDR for its own internal use and that accepts any required terms. Your Anthropic account team can check eligibility.